The cold-start-interview skill in the regulatory-legal plugin (anthropics/claude-for-legal) follows one of two paths, based on a choice the user made earlier in setup. On the quick start path, Claude asks only Part 0, which covers role, practice setting and integrations, plus the scope of the watchlist of regulators. It then writes the config with `[DEFAULT]` markers on everything else. Materiality threshold, digest cadence and policy library structure are among the items given defaults. The full setup path runs the whole interview flow.